**When I launch `claude remote-control`, a session already exists before I've opened one from my browser. Is that normal, and can I skip it?**

It's intended. Claude Code's Remote Control server pre-creates one session in the current directory at startup so that you have somewhere to type immediately. This is the `--create-session-in-dir` behavior, and it's on by default. With `--spawn worktree`, that first session remains in the current directory, while sessions created on demand get isolated git worktrees.

To start with no session at all, run:

```bash
claude remote-control --no-create-session-in-dir
```

Consider the cost before you do: with this flag, Claude Code archives the server's sessions when you stop the server, which leaves nothing to resume afterward.